**`httpx2.post` for the pushed authorization request**

`httpx2.post` sends Linked billing's pushed authorization request from Python, since no SDK covers `auth.claude.com`. The `httpx2` package comes with the Anthropic SDK. Here `body` is a dictionary of the request's fields and `CLIENT_ID` is your app's client ID. Linked billing is part of the Claude Platform OAuth beta.

```python
from urllib.parse import urlencode
import httpx2

response = httpx2.post("https://auth.claude.com/v1/oauth/par", json=body, timeout=10)
if not response.is_success:
    raise RuntimeError(f"Request failed: {response.status_code} {response.text}")

query = {"client_id": CLIENT_ID, "request_uri": response.json()["request_uri"]}
approval_url = f"https://auth.claude.com/oauth/authorize?{urlencode(query)}"
```